Couples using a wedding planner can switch Claude models midway through a chat, and the app quietly shortens old messages to tidy the history. The developer sends back the earlier thinking blocks, where Claude worked through the seating plan, and wonders whether they still count.

Preserved thinking on Claude Platform sets two conditions. Claude uses thinking blocks from earlier turns only if the current model can read them and nothing before them has changed, meaning the system prompt, the tools and the earlier messages. Shortening an old message breaks the second condition for the blocks after it, and a model switch keeps the first only when the new model can read those blocks.

On-demand compaction, the Messages API feature that replaces earlier messages with a summary, has its own rule. On models with preserved thinking, thinking blocks in the kept turns can stay valid under stated conditions.